**Q: If I leave out the version when reading a Bedrock agent with the Anthropic Terraform provider, I get the newest one, right?**

Right. In the `anthropic_beta_bedrock_agent` data source, which retrieves a Managed Agents agent on Amazon Bedrock, `version` is an optional Number argument. Omit it and the data source returns the most recent version of the agent. Set it to select a particular version instead; any value you give must be at least 1.

```hcl
data "anthropic_beta_bedrock_agent" "pinned" {
  agent_id = "<agent ID>"
  version  = 1
}
```

Here version 1 of the agent is retrieved.